A contractor closed her terminal before copying a tunnel's secret. She hesitates to ask for it again, fearing that a second request will generate a different value and invalidate the one her teammate already deployed.

Asking again does not change the value. In the Claude API's Tunnels API, `POST /v1/tunnels/{tunnel_id}/reveal_token` reveals the connector token, the credential used to run the tunnel, and repeated calls give back the same value until the token is rotated. She can repeat the request and receive the token her teammate has, provided no rotation has happened in between. After a rotation, the returned value differs.

Her call needs the `anthropic-beta: mcp-tunnels-2026-06-22` header, because the Tunnels API is in research preview and may change without a deprecation period.